A contractor hired to build an allergy clinic's symptom diary gets a ticket that reads "turn on the patient-data settings for Claude." She signs in to the Claude Console with her developer login, and the privacy page won't open.

The ticket refers to HIPAA readiness, the Claude API arrangement for protected health information (PHI). It is enabled from the **HIPAA compliance** card on the Data privacy page, at `platform.claude.com/data-controls/privacy`. That card is shown to organization admins who hold the HIPAA management permission.

When an organization is eligible but a user can't open the page or find the option, the user should ask an organization admin to complete the steps. The contractor should reassign the ticket and note one warning in it: enabling HIPAA readiness is permanent, and an administrator can't disable it later.